`always_ask` and `always_allow` are tool permission policies in Claude Managed Agents (beta), and your client's handler determines whether they differ in practice. When an agent's built-in tools or MCP tools ask for confirmation, the client has to answer every `agent.tool_use` or `agent.mcp_tool_use` event that has `evaluated_permission` equal to `ask`. If the handler replies with an allow to all of those calls, `always_ask` ends up behaving like `always_allow`.